**Code review: a file tool on an MCP server that skips the roots check**

The change under review adds a `convert_video` tool to a Model Context Protocol (MCP) server. The server uses roots, meaning the files and folders on the local machine that it has been granted access to. In language-neutral pseudocode, the submitted tool reads:

```
convert_video(path):
    convert the .mp4 file at path to .mov
```

**Blocking: the path is never compared with the roots.** The author's note says the roots already limit what this tool can reach. They do not do so without code. The MCP SDK leaves root restrictions unenforced, and implementing them is the server developer's job. As written, nothing in the tool stops it from working on a path outside the approved folders.

**Requested change.** Add the typical helper, such as `is_path_allowed()`. It accepts the requested file path, obtains the list of approved roots, tests whether the path falls within one of them, and answers true or false.

```
is_path_allowed(path):
    get the list of approved roots
    if path falls within one of the roots: return true
    return false

convert_video(path):
    if not is_path_allowed(path): return an error
    convert the .mp4 file at path to .mov
```

**Ordering matters.** The check belongs ahead of the actual file operation, as shown.

**Scope.** The same call is needed in any tool that accesses files or directories, so a directory-reading tool such as `read_dir` must make it too. Roots help prevent accidental access to sensitive files outside approved areas, and that protection exists only where the server performs these checks.